**Quick check on the pdf skill's zoom step: to get from a position inside a crop back to the full page image, I just add the point where the crop started, right?**

Right. Approach B (Visual Estimation) in the pdf skill's FORMS.md, part of the anthropics/skills repository, converts coordinates measured in a zoomed crop with two additions, where the offset is the crop's top-left corner on the page image:

```
full_x = crop_x + crop_offset_x
full_y = crop_y + crop_offset_y
```

In the worked example, the crop started at (50, 120) and the entry box starts at (52, 18) within the crop:

```
entry_x0 = 52 + 50 = 102
entry_top = 18 + 120 = 138
```

These refined pixel coordinates go into fields.json, with `image_width` and `image_height` given for the page.